The amendment-history component belongs to Commercial Legal, a plugin in the Claude marketplace. It traces how a contract has changed across its base agreement and all of its amendments. Two kinds of output are available: a summary of all the changes over time, or a provision trace, which follows one specific clause through the base agreement and the amendments.